A logistics startup has a route-planning agent that asks `claude-opus-5-6` for guidance on tricky schedules. The team decides to move the agent to Claude Fable 5.2, changes only the agent's model, and gets a 400 when saving.

The guidance comes from the advisor in Claude Managed Agents (beta), a model that the session's primary thread consults mid-turn. Its pairing with the agent's model is validated at save. An agent on Claude Fable 5.2 or Claude Mythos 5.2 accepts just two advisor models, `claude-fable-5-2` and `claude-mythos-5-2`, so Claude Opus 5.6 is no longer a valid partner. The fix is to change the advisor's `model` as part of the move:

```json
{"type": "multiagent_20261001", "advisor": {"type": "enabled", "model": "claude-fable-5-2"}}
```

Had the team picked Claude Mythos 5.2 for the agent, the same two advisor choices would apply.